The Customer.io connector places a specific restriction on deletes when it is used in Claude's apps. Every delete needs the user's approval, and that approval can't be set to always allow. Deletes in this connector go through their own tool, `cio_delete_api`, which is separate from the tools for reads and writes.